**Q: Doesn't `auto` mean every tool call gets approved automatically?**

I picked `BetaManagedAgentsPermissionPolicy::auto()` in my Rust agent's toolset so I could skip writing approval logic. Am I safe to leave it out?

**A:** No, you still need it. With the `auto` permission policy in Claude Managed Agents (beta), a tool call can pause and wait for your approval. Your application gives the answer from the loop in which it streams the session's events over SSE (server-sent events).

The decision logic is yours to write. It can ask a person or apply a rule of your own, based on the tool's name and input. If nobody is watching the run, deny the paused call, and never allow every paused call across the board.